**"Underage Posting" as a custom moderation category**

"Underage Posting" is an example of a category that a developer could add to the unsafe categories used for content moderation with Claude. Unsafe categories name the kinds of content the application wants flagged. This one suits a website that aims to prevent minors from creating content. Adding it is possible because the category list is not fixed and can be customized to whatever a particular application needs.